**Measuring plugin installs across an organization**

To learn how many different members installed a plugin, read the per-plugin figure that counts distinct installers. A single-day request limits it to users who installed on that day. A date-range request, made with `starting_date`, yields an exact distinct count recalculated for the full window, so adding daily results yourself is not how the API arrives at it. The value may also be null. In the Claude API's beta Get Plugin Usage response (`GET /v1/organizations/analytics/plugins`), this figure is `install_count`.